A real estate marketplace rewrites thousands of listing descriptions through the Claude API every night, and an editor looks at the results the next morning. The developer notices that the job runs long and types `/claude-api latency-optimize`, hoping to shave seconds off each call.

That subcommand of the `/claude-api` skill aims at a shorter wait per completed task. In this job nobody sits waiting for a response, so latency optimization is the wrong tool. When the traffic is something nobody waits on, `latency-optimize` is meant to say so and redirect the developer to two better fits: the skill's `cost-optimize` subcommand, and Batch Processing.

The developer's next move is to run `cost-optimize` on the nightly job and to look at Batch Processing for it. Latency work stays relevant for the parts of the product where a person is waiting, such as a chat box that answers a buyer's questions live.